In a unit test for a gym's class-booking assistant, a fake server answers every call with status 429 Too Many Requests. The developer's code calls Claude once, yet the fake server counts three hits before an exception appears.

The extra hits come from the Anthropic Python SDK, the client library for the Claude API. With default settings it retries certain failures up to two times, which makes three attempts in all. The failures that qualify are:

- connection errors
- timeouts
- 408 Request Timeout
- 409 Conflict
- 429 Too Many Requests
- 5xx server errors

No setup is needed, since a plain `Anthropic()` client already behaves this way. The test should therefore expect three requests. If a response carries an `x-should-retry` header, the SDK follows that header in place of the status. The `max_retries` option changes the count.